Changing what a prompt-based Claude moderation filter accepts is a matter of rewriting text. A developer modifies the descriptions or examples listed for "BLOCK" and "ALLOW", which tunes the filtering to specific needs or preferences, and passes the new string to the same classifier. In the Claude Cookbook's "Building a moderation filter with Claude" (March 3, 2024), that classifier is the Python function `moderate_text(user_text, guidelines)`, and it serves both a general comment policy and a rollercoaster forum policy through its `guidelines` parameter.